**Checklist before enabling files with our own authz layer?**

*Self-hosted Claude Managed Agents. Access decisions come from an authorization service we wrote. Its rules predate file support.*

Add rules for the `file:` actions. When you use your own authorization service, it needs rules that cover this family of actions, which belongs to the Files API (in preview on self-hosted servers, and off until you provide a file store). Two of the action names are `file:get` and `file:attach`. Treat those as examples and not as the whole set: the requirement applies to the `file:` actions in general, so a rule set that names only that pair may leave others uncovered.